**Q: We archived the only workspace that used our external key, so the key should now count as unused and be deletable, right?**

No, it still counts as attached. The Anthropic Terraform provider's `anthropic_external_key` resource, a CMEK external key config, has a read-only `attachment` attribute with the nested attributes `attached` and `unattached`. It reports whether any workspace uses the config to encrypt its data, and it counts both live and archived workspaces, because an archived workspace's data remains encrypted under the config. Only deleted workspaces are excluded.

The distinction matters for cleanup. The encryption path uses only an attached config. An `unattached` config is inert and can be deleted, while the API refuses to delete a key that an archived workspace still has as its `external_key_id`.